Key ideas survive, but the original wording of Claude's reasoning does not reach the developer through a Claude API response. What arrives was written by another model, which summarized Claude's full thinking, and it is delivered as a thinking block. Trying each `display` value in turn will not reveal the raw version. A developer with the uncommon need for it should contact Anthropic sales (sales@anthropic.com).